The first report from a stage lighting rental company's checker lists several Anthropic access events with no position in the log. A week later, one more turns up without a position, and the developer wonders whether both cases are harmless.

Only the first group is expected. The Access Transparency transparency log (beta, Compliance API) is created when the first event is recorded after enablement, and a logged event's position is served on the Activity Feed as `transparency_log_leaf_index`. Events served without an index on the verifier's first run are the organization's pre-log history.

The later event breaks a rule: while the organization is enrolled, no event may newly appear without an index. The checker can record which events lacked an index on its first run and flag any other that arrives without one. An event that previously had an index may not lose it either.